**Which hosts receive a vault credential's secret**

To learn which destination hosts get a credential's secret substituted into their outbound requests, read the list of strings called `allowed_hosts`. The Anthropic Terraform provider (public beta) nests that list inside `limited`, and beside `limited` stands `unrestricted`, an attribute with nothing nested in it. Both are children of `networking`, whose full path in the `anthropic_beta_vault_credentials` data source is `items.auth.environment_variable.networking`.

```text
networking
  limited
    allowed_hosts  (List of String)
  unrestricted
```